**Pairing session: a long-running shell job on Compute Engine that calls the Claude API**

Ines and Tomas are debugging a Bash script that authenticates through Workload Identity Federation (WIF) without an Anthropic SDK.

**Ines:** Walk me through what the script does.

**Tomas:** It asks the metadata server for a Google identity token, exchanges that at `POST /v1/oauth/token`, and uses the access token it gets back for Claude API requests. Right now the exchange returns `401`, `authentication_error`, and just `Authentication failed`.

**Ines:** That response won't tell you more. The deny reason is on the authentication history page in the Claude Console, at `platform.claude.com/keys/workload-identity?tab=history`. Our federation rule matches `email`, so I have a guess. What URL do you fetch?

**Tomas:** It ends in `identity?audience=https://api.anthropic.com`.

**Ines:** Append `&format=full`. That parameter makes the token include the `email` claim, and a missing `email` is the most frequent Google Cloud-side reason for a failed exchange.

**Tomas:** It went through. The response has an `access_token` beginning with `sk-ant-oat01-` and an `expires_in` number.

**Ines:** That's what success looks like, and the number is in seconds. How long does the job run?

**Tomas:** About four hours.

**Ines:** If that exceeds `expires_in`, one exchange at startup isn't enough. A shell script has to refresh on a timer and repeat the exchange. Fetch a new Google token as well, because those expire after roughly 1 hour.

**Tomas:** Would an SDK spare me the timer?

**Ines:** Yes. Give an Anthropic SDK a token provider, which is a function that returns a fresh identity token, and it calls the provider again and redoes the exchange automatically before expiry.